Closed to your team, open to your team, or open to your team and Anthropic: those are the access patterns in a customer-owned bucket under Enterprise Frontier Safeguards, a beta feature. The shared pattern belongs to Safety Cases, Safety Notices, and Safety Case Responses, together called Safety Correspondence. The readable copies of prompts and responses that your team opens, and that Anthropic's identities can't read in your bucket, are Transcripts. The encrypted prompts, responses, and model reasoning that your team can't read are Sealed Safety Data.